`W3CTraceContextPropagator` and `W3CBaggagePropagator` are the two propagators in the OpenTelemetry setup for the Anthropic TypeScript SDK. Both are wrapped in a `CompositePropagator` and registered globally, and the SDK then uses that registration to send the `traceparent` and `baggage` headers. The three classes share one package, `@opentelemetry/core`, while `propagation` is imported from `@opentelemetry/api`.

```typescript
import { propagation } from "@opentelemetry/api";
import {
  CompositePropagator,
  W3CBaggagePropagator,
  W3CTraceContextPropagator,
} from "@opentelemetry/core";

propagation.setGlobalPropagator(
  new CompositePropagator({
    propagators: [new W3CTraceContextPropagator(), new W3CBaggagePropagator()],
  }),
);
```